**`cache_control` on the last tool in Claude prompt caching**

`cache_control`, the field that sets a prompt cache breakpoint in the Claude Messages API, caches every tool definition when it sits on the last entry of the `tools` array. The marked tool and all tools defined before it are cached as a single prefix. In this JSON request body, only `get_time` is marked, and `get_weather` is cached along with it:

```json
{
  "model": "claude-opus-5-6",
  "max_tokens": 1024,
  "tools": [
    {
      "name": "get_weather",
      "description": "Get the current weather in a given location",
      "input_schema": {
        "type": "object",
        "properties": { "location": { "type": "string" } },
        "required": ["location"]
      }
    },
    {
      "name": "get_time",
      "description": "Get the current time in a given time zone",
      "input_schema": {
        "type": "object",
        "properties": { "timezone": { "type": "string" } },
        "required": ["timezone"]
      },
      "cache_control": { "type": "ephemeral" }
    }
  ],
  "messages": [{ "role": "user", "content": "What is the weather and time in New York?" }]
}
```